**Managing a Claude organization from an SDK or the CLI**

Scripts that work with members, invites, workspaces, workspace members, or API keys don't need hand-written HTTP requests. The same is true for organization info, rate limits, service accounts, customer-managed encryption keys, and the issuers and rules of workload identity federation. Since August 26, 2026, these parts of the Admin API can be reached from the `ant` CLI and from seven SDKs: Python, TypeScript, C#, Go, Java, PHP, and Ruby. In the SDKs, look under `client.beta.organization`.